HIPAA readiness and Enterprise Frontier Safeguards (EFS, in beta) don't go together in one organization. After HIPAA readiness is turned on, it can't be turned off again, and that organization can't get EFS. A company that serves Claude to customers and wants EFS for its internal organization, the separate one its staff use, therefore needs to leave HIPAA readiness off there.